An admin on a Team plan who looks for the **Claude Tag version** controls in order to migrate from the earlier Claude in Slack may not find any. That is expected in one case, and no migration work is required there. The case is a Team plan organization that has the single switch named **Respond in channels**, since such an organization does not have the version controls at all.